To keep sign-ups open on a live Linked billing app in the Claude Platform OAuth beta, know which edits narrow them. New connections become limited to test users when you alter the app's name, logo, homepage, or redirect URIs, because each sends the app to Anthropic's review. Approval lifts the limit and rejection leaves it in place. Updates to permissions or client authentication carry no such cost, as they trigger no review. Organizations that Anthropic invoices for API usage skip review for both publishing and changes, under invoiced billing.